A food-truck ordering app has retired its summer menu, but the Claude Managed Agents assistant keeps a note on summer specials that every new session can read. The developer wants the backend to drop that file outright, without starting a session and asking the agent to tidy up.

The note is a memory, one text file in a memory store, and the host application can remove it directly with `memories.delete`. The call addresses the memory by its `mem_...` ID together with the store ID, not by its path. In Python:

```python
client.beta.memory_stores.memories.delete(mem.id, memory_store_id=store.id)
```

The removal is recorded as a memory version with `operation` `"deleted"`. Memory stores are in public beta; the SDK sets the `agent-memory-2026-07-22` header, and adding `managed-agents-2026-04-01` to this call returns a 400.